**Q: I work in plant IT, and operations says they'll send me an "export specification" from the Claude for Manufacturing custom-connector skill. How much will I have to chase down myself?**

By design, nothing that the skill should already have asked about. The export specification is the deliverable at Tier 7, the scheduled-export rung of the skill's access ladder, and it is meant to be complete enough to hand to an IT department as-is. It should give the exact fields with types and units, the format, encoding, naming convention, landing path and cadence, and what to do about late or corrected records. The skill's standard is that no follow-up call is needed to fill such gaps.